A ski resort wants an agent that turns the morning's snow measurements into a short conditions report, and another that answers guests' questions about lift passes. The developer has read about agent teams and wonders whether to add helpers.

Neither agent needs them in Claude Managed Agents (beta). Simple or single-step agents, like the report writer, need no roster (agents to delegate to) and no dynamic workflows (agent-written programs that run many agents in phases). An agent that answers one question at a time is the same case, provided answering needs no fan-out. Every agent in a workflow run uses tokens, and extra checkers multiply the cost of each answer.

There are two exceptions. An agent that delegates a question's reading to copies of itself gets a roster with workflows disabled, and a requested team of helpers or specialists gets workflows enabled.